Among its drafting rules, the `cease-desist` skill of the ip-legal plugin (Anthropic's claude-for-legal repository) lists "jurisdiction-specific hooks" that Claude should watch for when drafting a cease-and-desist letter. In US matters there are three: Anti-Cybersquatting (15 U.S.C. §1125(d)) for domain matters, §43(a) for unregistered marks, and §504(c) for pre-registration timing. For a matter outside the US, the skill tells Claude to flag the forum and note that the draft may need foreign associate review.